Productivity gains of two hundred to two thousand percent could be generated by financial institutions that adopt AI agent workflows for fraud detection. That estimate is McKinsey's rather than Anthropic's own. Anthropic cited it on October 30, 2025, in "Building AI agents for financial services", as an example of agents moving beyond pilot programs toward concrete business value.